**Sharing a Claude Security Project with the whole organization**

A Claude Security Project can be shared with your entire organization. This option exists in addition to giving specific members a Full, Triage, or View role through the Project's Share button. A Project groups up to eight repositories that Claude scans for security vulnerabilities, and it is the unit of access control and billing. Claude Security is in beta for Claude Enterprise accounts, and each person who uses it needs a seat that includes Claude Code.